**Matching payment questions to PayPal, Stripe or Square**

Questions about tips, in-person sales or splits by location point to Square. Subscription revenue and refunds point to Stripe, while disputes and transaction detail point to PayPal. For settlements and fees, both PayPal and Stripe are named as useful. This division of strengths among the three payment processors is given in the report-builder skill, which Anthropic includes in its small-business plugin.